**The important line got cut off**

Gabriel investigates outages with a skill whose script dumps every matching log entry. On a busy day it printed an enormous result, and the entry that explained the failure, near the end, never reached the agent.

Many agent harnesses (the software that runs an agent's tools) automatically truncate tool output beyond a threshold, for example 10-30K characters, and critical information can be lost that way. Scripts in Agent Skills should therefore aim for a predictable output size. One that might produce large output should default to a summary or a reasonable limit, and support flags like `--offset` so the agent can request more when needed.

Gabriel makes his script return a limited batch by default, and the agent fetches later entries with a follow-up call:

```bash
python3 scripts/search_logs.py --offset 100
```